**Hi! I have a little build script and wanted to import the package.json from Anthropic's AWS package for TypeScript. Was that ever supported, or am I misremembering?**

You remember correctly. Version 1.2.0 of the AWS SDK package in Anthropic's TypeScript SDK repository (`packages/aws-sdk` in `anthropic-sdk-typescript`) added support for importing `package.json` from each package. It was released on 2026-12-09, and this was the only feature listed for it. The release before it, 1.1.0 from 2026-10-22, predates the change, so check that your script runs against 1.2.0 rather than an earlier version if it depends on that import.